Nadia's message handler crashes on certain incoming messages from a tool server. Her code reads an identifier from every message so that it can send a reply, and these messages have none.

Those messages are notifications in the Model Context Protocol (MCP), which an MCP server uses to tell a subscribed MCP client about changes. A notification such as `notifications/tools/list_changed` has no `id` field, by design. It follows JSON-RPC 2.0 notification semantics, where no response is expected or sent. In protocol version 2026-07-28 it looks like this:

```json
{
  "jsonrpc": "2.0",
  "method": "notifications/tools/list_changed",
  "params": {
    "_meta": {
      "io.modelcontextprotocol/subscriptionId": 4
    }
  }
}
```

The `4` inside `_meta` identifies the subscription and does not call for an answer. Nadia changes her handler to process such messages without replying. The usual follow-up is a fresh `tools/list` request with its own `id`.